`completion.completion` held the generated text of a Text Completions call in the `anthropic` Python SDK 0.x. After the port to Messages, which 1.x requires, the output is in the blocks of `message.content`. The replacement joins the `text` of every block whose `type` is `"text"`.

```python
message = client.messages.create(
    model="claude-opus-5-6",
    max_tokens=256,
    messages=[{"role": "user", "content": "Why is the sky blue?"}],
)
print("".join(block.text for block in message.content if block.type == "text"))
```